After a week of having Claude generate slide decks and spreadsheets, a marketing analyst has lost track of what exists. She wants to see every file, check one's details, pull a copy down and remove a draft she no longer needs.

The Claude Skills Cookbook shows four Files API methods that cover these jobs, all on `client.files`. `download` fetches a file's binary content. `retrieve_metadata` returns information about a file. `list` returns all files, which she can loop over through `files.data`, reading each `filename` and `created_at`. `delete` removes a file. Every method except `list` takes the `file_id` that came back when the skill created the file.

```python
content = client.files.download(file_id="file_abc123...")

info = client.files.retrieve_metadata(file_id="file_abc123...")

files = client.files.list()
for file in files.data:
    print(f"{file.filename} - {file.created_at}")

client.files.delete(file_id="file_abc123...")
```